**Keeping a test runner out of production on AWS**

Last week the automated test suite for a restaurant-reservation assistant sent its traffic to the live project area by mistake. The team, which uses Claude Platform on AWS, wants the test runner to reach only the sandbox.

Two mechanisms work together here. Each request states which workspace it targets in the `anthropic-workspace-id` header, using an identifier such as `wrkspc_01JwQvzr7rXLA5AGx3HKfFUJ`. AWS identity and access management (IAM) then decides whether the caller gets in: policies that name a workspace's Amazon Resource Name (ARN) grant or deny access to that workspace. The team can grant the test runner access by naming the sandbox workspace's ARN and deny it by naming the production workspace's ARN.

People signed in to the Claude Console are a separate matter. A Console session spans the entire organization, and some Console pages bypass IAM checks.